Codebase migrations, automated code review and test generation are the most demanding workloads at Mercado Libre, and the Latin American e-commerce and financial technology company runs them with Claude Code, which also supports individual developer productivity there. Anthropic's case study reports that the company compared several AI providers in search of one able to take on more of its operational burden autonomously and make its engineers more effective.